**I'm running sessions in a self-hosted sandbox environment. Am I supposed to send the heartbeat requests myself, or does something handle that?**

Something handles it. In the Claude API's beta Environments API, the heartbeat call is the Record Heartbeat endpoint:

```
POST /v1/environments/{environment_id}/work/{work_id}/heartbeat
```

The pre-built environment worker that ships in the SDKs and CLI calls this endpoint automatically as part of orchestrating sessions with self-hosted sandbox environments. Anthropic's API reference lists Record Heartbeat as a reference only and states that you do not need to invoke it directly. The path identifies both the environment (`environment_id`) and the individual work item (`work_id`) that the heartbeat is for.